A six-page memo titled "How we should test the plant-care chatbot" sits in a garden retailer's shared drive. It lists good intentions, yet nobody can execute it, and on release day the team still ships its Claude-powered bot on instinct.

The `/claude-api build-eval` command in the claude-api skill targets that gap. Its goal is a runnable eval that the user trusts and that could be used to make deploy decisions. A document about evals is explicitly not the deliverable.

The command runs an interview and then builds working parts: example inputs, a runner that sends each input through the chatbot, and a grader for each output. Trust comes from two approvals along the way, in which the team accepts the inputs and the grading method. The result is something the retailer can run before a release to see whether a change helped.